While Claude works out a marathon training plan, a running-coach app shows "Analyzing your pace…", a line the developer hard-coded. She wonders whether the Claude API can supply something for that interval itself.

It can, through the `display` field on the request's thinking configuration. The field determines what streams while the model thinks, and there are three possibilities:

- **Nothing readable.** The thinking still runs in full, but the final text after it can start sooner.
- **A readable summary,** meant for a chat UI. On some models it arrives only when thinking ends and fills none of the wait.
- **Short progress notes** written between tool calls, meant for an agent UI. Only some models write them.

Values and defaults vary by model, so she checks Claude's thinking documentation for the model she uses before choosing.